**So we still run the witness interviews and give the Upjohn warnings ourselves, even with the employment-legal investigation skill?**

Yes, both jobs stay with people. The internal-investigation skill in Anthropic's claude-for-legal employment-legal plugin lists these among the things it does not do. On interviews, its role is record-keeping: it logs interview notes, but it does not interview witnesses.

Upjohn warnings are handled the same way. The skill tracks whether they were given, and it neither gives them nor replaces them. That status also appears in the brief the skill offers a non-lawyer to take to an attorney before an external response, which notes whether the warnings were given or not.